**Q: I'm fairly careful about C++ memory, so when my Zoom raw video capture shuts down I plan to `delete` my video delegate. That's my responsibility, isn't it?**

No, leave it alone. In the Zoom Windows Meeting SDK, the renderer delegate, meaning the object whose `onRawDataFrameReceived()` callback receives raw frames, is deleted automatically by the SDK. The Zoom plugin's raw video capture guide explicitly says an app must not call `delete` on it. Cleanup consists only of setting the `videoHelper` and `videoDelegate` pointers to `nullptr`:

```cpp
// Renderer delegate is automatically deleted by SDK
// Don't call delete on videoDelegate yourself!

// Just null out the pointer
videoHelper = nullptr;
videoDelegate = nullptr;
```